**Production rule for approved custom tool calls (Claude Managed Agents)**

To keep closed calls from running, a production client needs proof that its approval reached a call that was still open. An HTTP 200 on `user.tool_confirmation` isn't proof, because closed calls return it as well. Claude Managed Agents supplies the proof on the stream, where the server echoes your `allow`; a closed call's confirmation is never echoed. Take a turn with calls A and B, where you approved B. B's echo can be held behind A, so respond to A without waiting, and execute B once its echo shows.